An accounting tool written in Ruby uses the same calculator in three places: a one-off request, a streaming chat and an automated loop. Its maintainer wants tool calls that always match the schema, plus caching, without repeating the settings at each call site.

In the Anthropic Ruby SDK she declares them once on the `Anthropic::BaseTool` subclass with `tool_options`, which sets properties of the tool definition. The options are sent whenever the tool is passed in `tools:`, whether to `create`, `stream` or the beta tool runner.

```ruby
class Calculator < Anthropic::BaseTool
  doc "i am a calculator and i am good at math"
  input_schema CalculatorInput

  tool_options strict: true, cache_control: {type: :ephemeral}

  def call(expr)
    expr.lhs.public_send(expr.operator, expr.rhs)
  end
end
```

Here `strict: true` guarantees schema-conformant tool calls, and `cache_control: {type: :ephemeral}` puts a prompt-caching breakpoint after this tool. `CalculatorInput` is her input schema class.